**Using a Google Cloud project for Claude in Office**

When an organization wants Claude's Office add-ins to send requests straight to Google Cloud Vertex AI, authentication happens through Google OAuth. The IT team therefore configures a Google OAuth client with the redirect URI of the add-in. It also needs a Google Cloud project where Claude model access is available and the Vertex AI API is turned on. This third-party connection path of Claude for M365 goes by the name Vertex AI direct.